**Still receiving Cowork events after pressing Clear**

*Q: I thought Clear cut off all Cowork telemetry at once. I cleared our monitoring settings, saved a different collector, and that new collector is receiving events with content from older sessions. How?*

The **Clear** button under **Monitoring** in **Organization settings > Data and privacy** doesn't stop activity that is already running. Chats and Cowork cloud sessions in progress can keep sending OpenTelemetry events, content included, until they stop running. They can send those events even to a collector that you saved in the meantime, which matches what you're seeing.

Cowork sessions that had already started on a user's computer can keep sending events to the removed collector.